A technician diagnosing a faulty board needs to know exactly which pad to probe. One diagnostic agent answers this by creating a unified electrical graph and reasoning over it after the user drops in a schematic and a boardview and describes the symptoms. It reads the measurements and keeps revising its hypotheses until the issue is diagnosed. That agent is part of Wrench Board, which won Alexis Chapellier second place in the Built with Opus 4.7 hackathon.